A developer migrating an infrastructure-automation agent to a current Claude model assumes the old prompt is either all obeyed or all obsolete, and wants to keep or scrap it in one piece.

Results from an engagement census are usually more mixed than that. The census counts, in existing transcripts, the artifacts each instruction demands, minus the prompt's own occurrences of each marker. In one measured case, a forced-reasoning ritual counted zero everywhere, while an instruction to write a plan file was engaged in 17 of 20 runs.

The two kinds call for different handling. Ignored text is nearly free while cached, so deleting it saves nothing. An engaged instruction produces real actions, and actions are what prompt cost scales with. The developer should count instruction by instruction on the agent's own transcripts, since those figures come from one case.